A founder building a recipe-planning app creates a new workspace on Claude Platform and leaves storage at the Anthropic-managed option. Her co-founder asks whether any person at Anthropic might ever look at the meal requests their app sends to Claude.

The relevant process is called Anthropic Human Review. Anthropic's automated safety monitoring checks an organization's prompts and responses, and a small, specialized team of approved reviewers at Anthropic can then review what that monitoring finds. No other team at Anthropic reviews those findings.

Because the workspace is new and uses Anthropic-managed storage, Anthropic Human Review is on by default, even though the founder never enabled it. The reviewers access data only while the setting is on. Her answer to the co-founder is that a person can see content flagged by monitoring, that the person belongs to that approved team, and that this holds while Anthropic Human Review stays on.